**Q: Can I transfer a departed employee's legacy Claude artifact to myself so that I can unshare it?**

No. A legacy artifact, the type that shows "Publish" or "Share & copy link" instead of "Share," can't be transferred, and only its creator can unshare it. It also doesn't appear under Published artifacts in Organization settings > Artifacts, so an Owner can't stop sharing it there. After the creator has left your organization, you have two options. You can add that person back with the same email address so that they can unshare it. On Enterprise plans, you can instead permanently delete the chat the artifact was made in through the Compliance API.